**`created_at[gte]` on List Review Notices**

`created_at[gte]` is an optional date-time query parameter of `GET /v1/compliance/review/notices` in the Claude API's beta Compliance API. It returns notices whose `created_at` is at or after the given time. The boundary is not strict: notices slightly older than the given time are returned as well, so that a poll misses no notice. A polling client therefore matches results by `id`, the notice's unique ID (`rvn_...`), and does not treat every returned notice as new.